"Anyone can read our ID in the browser's address bar, so what stops an impostor?" asks a reviewer of a parking-appeal letter generator. The product uses Linked billing, the beta feature that charges Claude usage to each customer's own Claude organization.

Seeing the ID is expected. The client ID is public, and it travels with every request to `auth.claude.com`, Anthropic's authorization server, including the redirect that takes a customer to the approval page.

Proof of origin comes from something else. The back end sends a client assertion, a short-lived JWT that the developer's own identity provider issues to it, to show that a request to `auth.claude.com` comes from the app. That token is the sensitive one: whoever intercepts a client assertion can use it until it expires.